Before turning to primary sources, a law clinic student needs a framework for the issue, and state practice guides, CLE materials and law review notes on contested issues can supply it. Anthropic's legal-clinic plugin lists such secondary materials in its research roadmap for orientation alone, and they are not to be cited. The roadmap that contains them is the output of the plugin's `research-start` skill.